People from outside an organization whom a member trusts are called trusted guests in Claude Meetings, and a setting decides whether they are allowed. Anyone checking when that setting was switched can query `GET /v1/compliance/activities` in the Claude Compliance API and read the `updates` of `ClaudeOrganizationSettingsUpdated` activities. There, `previous_value` gives the earlier state and `current_value` the later one, as optional boolean-or-null fields. The matching schema object is `ClaudeMeetingsTrustedGuestsEnabled`, whose `type` is `claude_meetings_trusted_guests_enabled`.